**Q: Why does the notes column sit on the far right of the table in Claude for Legal dashboards, and what else is that table supposed to do?**

The placement is deliberate. The dashboard template (`references/dashboard-template.md`) in Anthropic's claude-for-legal repository says to put a "details" or "notes" column last because it is the one that gets truncated. As for the rest, the template specifies a table that is sortable, filterable and color-coded by severity or status. Its columns are the ones that were in the original output, trimmed to what fits on a screen. The table is the fifth of the dashboard's six parts, below the charts and above the "What next?" decision tree.